A Claude Code user who wants to see nothing but the prompt they wrote, a single line summarizing the work, and Claude's response has a slash command for that view. On September 11, 2026, version 2.1.269 began recommending it through one of the tips shown with the spinner. The command that the tip named is `/focus`.